# Design note: a routine for tuning effort in Claude Code

**Goal.** Find, for each recurring type of task, the Claude Code effort level that fits its complexity. Effort is the signal for how many resources the model should spend.

**Baseline.** Every task type begins at the default. That level sits in the middle of the range and is not arbitrary: it is tuned per model so that most tasks finish without overspending.

**Stepping down.** Candidates are tasks known to be simple, which should not need much time or many turns, tool calls or document reads. Once such a task has run at the default, it runs again one level lower. If quality looks the same, it drops another level, and the process continues one step at a time until a difference in quality appears.

**Stepping up.** Two kinds of task qualify. The first should take a long time and involve many turns and double-checking. The second produces results that a developer cannot quickly verify, so more self-checking by the model is wanted. The procedure mirrors the downward one: up one level, rerun, and stop when Claude starts finishing what it should.

**Measurement.** The `/usage` command covers the current session and no other, so Claude Code will not assemble the comparison. Each level gets a fresh session with the identical prompt:

```bash
claude --effort medium
```

At the end of the run, the developer enters `/usage`, notes the token count for the session, exits, and starts the next level fresh. The recorded counts, read alongside the quality of each result, show which level the task type needs.